A freelance developer, Tomás, has built a dialog in his MCP client with a "Submit" button. He is unsure what to send back when someone clicks it, and whether a request to open a link needs the same payload.

In Model Context Protocol (MCP) elicitation, where a server asks the user for information through the client, clicking "Submit", "OK" or "Confirm" maps to `action: "accept"`. Under the 2026-07-28 specification, this value means that the user explicitly approved and submitted.

The payload depends on the mode. In form mode, `content` carries the submitted data, which matches the schema that the server requested:

```json
{
  "action": "accept",
  "content": {
    "propertyName": "value",
    "anotherProperty": 42
  }
}
```

In URL mode, which directs the user to an external URL, Tomás omits `content` and returns `{"action": "accept"}`. There it signals consent to the interaction, not that the interaction has finished.